**`Converter.dump` and request bodies in the Anthropic Ruby SDK**

`Converter.dump` supplies the wire names of fields in the `anthropic` gem, so a field goes out as `format`, not `format_`. Two related rules appear in the repository's CLAUDE.md. Request bodies are symbol-keyed, so string keys in a user's hash should be normalized once at the boundary; a stray `"model"` string key once duplicated that field on the wire. And `Time` values are sent as RFC 3339 using `iso8601`, never `to_s`.